An agent that needs to look something up in Postgres documentation or in Tiger documentation can do so through a plugin from the Claude marketplace. The same plugin also lets the agent learn database skills. Both abilities, searching the Postgres (pg) and Tiger docs and learning those skills, belong to pg-aiguide.